A ticketing startup for small music venues is writing a type definition for the jobs that its poster-copy agent runs. The developer also plans to tag every job with venue, artist, city, genre and half a dozen other labels.

A Claude Managed Agents session object supplies these basics:

| Field | Value |
|---|---|
| `type` | always `"session"` |
| `id` | unique session ID |
| `title` | human-readable title |
| `status` | `idle`, `running`, `rescheduling` or `terminated` |
| `created_at`, `updated_at` | ISO 8601 timestamps |

Tags belong in `metadata`, an object of user-provided key-value pairs with a maximum of 8 keys. Ten labels won't fit, so the developer picks up to eight for the session and keeps the rest in the startup's own database, keyed by `id`.